A message telling the user to install the AWS CLI and sign in again appears in Claude Desktop on 3P with Amazon Bedrock when the app fails to locate the CLI and so has no way to run `aws sso login`. The situation arises under named profile authentication (`inferenceBedrockProfile`) when the key giving the absolute path to the `aws` executable is unset. That key is `inferenceBedrockAwsCliPath`.